Build tier limits for Claude's Message Batches API sit between those of the Start and Scale tiers for request rate and queue size. An organization on the Build tier can make up to 2,000 requests per minute and keep up to 300,000 batch requests in the processing queue. A batch request is a single part of a Message Batch, and one batch can hold at most 100,000 of them. The limits are shared across all models.